# Screen landmarks: confirming each setup phase of Claude Platform on AWS

An account on Claude Platform on AWS, the Anthropic-operated Claude API accessed through AWS, is set up in four phases. Each phase shows something on screen that confirms where you are.

| Phase | What you should see |
| --- | --- |
| 1. Sign up on the AWS Console service page | A **Sign-up in progress** banner, then an automatic redirect |
| 2. Complete the Anthropic organization setup | A service page sidebar with **Home**, **API keys**, **Quickstart**, and **Workspaces** |
| 3. Note the workspace ID | A prompt to create a workspace, then an ID starting with `wrkspc_` |
| 4. Sign in to the Claude Console | An **Account managed by AWS** indicator |

**The banner.** It appears after you click **Sign up**, select the checkbox agreeing to Anthropic's End User License Agreement, the AWS Privacy Notice, and the AWS Customer Agreement, and click **Continue**. Stay on the page. AWS needs a few minutes to handle the AWS Marketplace subscription, and it redirects you when it finishes.

**The sidebar and the prompt.** Once the organization exists, the AWS Console adds the four sidebar entries and asks you to create a workspace.

**The ID.** An alphanumeric identifier follows the `wrkspc_` prefix. Look for it under **Workspaces** on the service page or in the Claude Console.

**The indicator.** It sits in the bottom-left of the Claude Console sidebar after you sign in through the AWS Console. In that session the Claude Console is scoped to your Claude Platform on AWS organization.